To find out what Claude in Slack costs for a particular team, an organization on a Team or Enterprise plan can measure it with a pilot. An Owner first sets a spend limit, the cap on how much Claude Tag can take from the usage balance in a billing period. The team then uses Claude Tag in its channels, and the figures appear broken down by channel. That breakdown is on the usage page in admin settings: https://claude.ai/admin-settings/usage/claude-tag.